Retrieve a Memory, the beta Claude API endpoint at `GET /v1/memory_stores/{memory_store_id}/memories/{memory_id}`, accepts three headers that are each marked optional. `anthropic-version` takes a string. `anthropic-beta` takes an array of `AnthropicBeta` values. `anthropic-workspace-id` takes a string. The endpoint fetches one memory, a text document held in a memory store.